# How to work with Claude Code in Warp

Warp is an agentic development environment built on an open-source terminal. Developers use it to run coding agents, Claude Code among them, either locally or in the cloud. Anthropic's case study of Warp reported that the terminal had hosted 10 million Claude Code sessions to date, at a rate of over 400,000 a week. These are the main ways to use the two together.

1. **Run it locally.** Warp provides an environment for running Claude Code on your own machine.
2. **Give review feedback.** Warp's code review feature sends your comments directly to Claude Code in the terminal.
3. **Parallelize.** Warp can spawn Claude Code as a sub-agent for parallel work across a codebase.
4. **Start a cloud run from the terminal.** Oz, Warp's cloud agent orchestration platform, launches cloud runs of coding agents, including Claude Code and Warp's own Warp Agent.
5. **Trigger a run from another tool.** Oz has first-party integrations with Slack, Linear and GitHub, and runs can be started programmatically via API or SDK.
6. **Manage everything in one place.** Agents can be started from any surface via CLI, API or SDK, and all of them are managed in a central control plane.

Warp leaves the choice of model and coding agent to the user. Olivia Johnston, Senior Product Marketer at Warp, said that for a lot of customers, providing the best place to build with agents means "giving them the flexibility to choose their favorite coding agent." She added, "They've invested in tooling and want help building automations, but they want to keep using what they already have."